Swapping Claude Fable 5 for Claude Opus 5.6, Claude Sonnet 5.6 or Claude Haiku 5.5 in a Claude API request changes an unset value from `high` to `medium`. Swapping it for Claude Fable 5.2 leaves that value at `high`. The setting in question is the effort parameter, the control that steers how much a model with adaptive thinking thinks. Support is not universal: where a model lists no default effort, the parameter is unsupported.